`/invite @Claude`, run inside a Slack channel, adds the Claude app for Claude Tag to that channel:

```
/invite @Claude
```

A member has three other ways to add it. Selecting **Add to channel** works on a channel that Claude suggests in a direct message. Selecting a channel in a weekly suggestion message also adds it. Finally, when Claude drafts a message in a direct message for a public channel it isn't a member of, selecting **Approve and post** makes Claude post the message and join that channel.